Topic adherence and citation provision relevance are task metrics in Anthropic's car insurance example of a Claude support chatbot. Topic adherence aims for 95 percent of responses to relate directly to car insurance or to the customer's specific query. Citation provision relevance tracks the frequency and relevance of the links or sources that Claude offers. Its target is 80 percent, counted over those interactions where additional information could be beneficial, not over every chat.